An SDK middleware that is registered after the client-side fallback middleware sees every request, which makes it the place to log each attempt. Client-side fallback is the beta Claude Platform feature that retries a refused request on the fallback models a developer lists. A logging middleware in that later position observes the original request as well as each retry that follows a refusal.